The full evaluation suite and a full security review are both required before a new version of an Agent Skill reaches production. The evaluation suite is the set of representative queries submitted with the Skill, covering cases where it should trigger, cases where it should not, and ambiguous edge cases. It should be run in its entirety ahead of promotion. On the security side, an enterprise handles every update as though it were a new deployment, so the review is repeated in full for each version.